Whether to keep a subagent that has been converted from a handoff into a tool is a decision left to the person, not to Claude. Once the new variant has been scored against the last kept one, the comparison lands in one of four categories: it holds, it is unclear, it is worse, or it is still worse after a fix. Claude turns that category into a recommendation and brings it to a check-in. Anthropic's single-agent-loop-kit sets out this arrangement under the Decide heading of step 4 in its skill.